Grace, a QA lead, needs a test-reporting tool connected to Claude Code, but `claude mcp add` keeps answering that her organization allows only MCP servers that plugins provide. Editing `.mcp.json` by hand won't help: with the managed setting `strictPluginOnlyCustomization` set to `true` or to a list containing `mcp`, Claude Code doesn't load servers from `.mcp.json` or `~/.claude.json`.

If a plugin that provides the server exists, Grace can install it herself. Otherwise she asks her administrator, who has two options. One is to distribute the server in a plugin. The other is to provide it through the `managedMcpServers` managed setting, which applies only when the server is a remote HTTP or SSE server. For any other kind of server, the plugin is the route to ask for.